# Worked example: a first reply from Claude Sonnet 5 in Amazon Bedrock with Python

A developer wants to send one message to Claude Sonnet 5 through bedrock-mantle, one of the Amazon Bedrock endpoints for Claude. She already has what this requires: an AWS account, Python 3.10 or later, and the AWS CLI. She has also signed in from her terminal through IAM Identity Center, AWS's sign-in service.

Her first step is to install Anthropic's Python SDK together with its Amazon Bedrock support:

```bash
pip install -U "anthropic[bedrock]"
```

Next she saves this as `first_reply.py`:

```python
from anthropic import (
    AnthropicBedrockMantle,
)

client = AnthropicBedrockMantle(
    aws_region="us-east-1",
)

message = client.messages.create(
    model="anthropic.claude-sonnet-5",
    max_tokens=1024,
    messages=[{
        "role": "user",
        "content": "Hello, Claude",
    }],
)

for block in message.content:
    if block.type == "text":
        print(block.text)
```

The file does three jobs. It builds a client, the object that requests travel through, for the `us-east-1` Region, which matches the Region in her AWS CLI profile. It sends the single user message "Hello, Claude" to the model whose ID is `anthropic.claude-sonnet-5`, with `max_tokens` set to 1024. Finally it walks through `message.content` and prints the text of every block whose type is `"text"`.

Nothing in the file is a key. `AnthropicBedrockMantle` discovers AWS credentials on its own, and that includes the ones her IAM Identity Center sign-in produced.

She runs it:

```bash
python first_reply.py
```

Claude's reply prints in the terminal. In that same terminal she then runs `aws sts get-caller-identity` to see the account and role she is signed in as, because the usage goes on the AWS bill and the account should be the one her admin named.